An analyst at an investment firm is trying the Research Desk workshop from anthropics/cwc-workshops on a weekend. She types a question to the head of research, the agent she chats with in the web console, but the code that sends her message is still an empty stub. She wants the finished version.

It is in the `research-desk/solutions` folder, in `src/lib/orchestrator.ts`. That one file covers two of the numbered `TODO(workshop-N)` stubs, TODOs 1 and 7, and contains the `user.message` send and the dispatch handler. In this workshop the head of research dispatches one filing analyst per ticker through a custom tool that the app's own server fulfils, so she will want this file again for the dispatch handler. She can compare it with her own `src/lib/orchestrator.ts` or copy it over; copying brings in both pieces at once.